Clicking a Claude Console link lands you in whichever Anthropic organization the browser is already signed in to. For that reason, sign in first from the AWS Console: on the **Claude Platform on AWS** service page, pick **Admin** and then **Sign in**. This gives you the Admin role, one of three requirements. The others are IAM permissions on your IAM principal and organization access to the feature being set up, the Enterprise Frontier Safeguards (EFS) beta.